Before an agent executes a strict tool call from Claude Sonnet 5.6, it should confirm why the response stopped and deal with any failure. The same holds before parsing JSON from structured outputs. Schema mismatches are rare, but a response can fail to match, and code written for Claude Sonnet 5.5 has never seen the value that flags it. Amazon Bedrock reports the case as an error. Elsewhere, the mismatched response can carry the new stop reason `schema_enforcement_failed`.